Failed requests are a late way to learn that something changed for a customer. Suppose a platform onboarded a customer some time ago and has not looked at their standing since. Anthropic may have taken back the approval in the meantime, and it can then refuse the customer's requests in any workspace where the safeguards are on. A platform that checks regularly after onboarding would have seen the change sooner. The approval in question is the customer's approval for Enterprise Frontier Safeguards (EFS).